**Q: Checking my mental model: when I call `CreateVideoContainer` in Zoom's Windows Meeting SDK, it makes a child window that I don't manage myself. Correct?**

Correct. In Custom UI mode, where your app supplies its own meeting window, `CreateVideoContainer(hParentWnd, rc)` makes the Zoom Meeting SDK for Windows create a child HWND (window handle) inside your parent window. You never see or manage that child HWND directly. According to the Zoom plugin for Claude, the SDK owns the child window's WndProc (its window procedure), binds a D3D11 swap chain to the child HWND, and composites all video onto one surface there. Your own parent window and its WndProc stay under your control.